**Aren't LLM classifiers just black boxes? I'd get a label back and have no idea why it was picked.**

An LLM classifier can return more than the label. The Claude Cookbook guide "Classification with Claude" (published May 19, 2024) counts this among the advantages of using large language models for classification: they are able to provide natural language explanations and justifications for their decisions. That makes the classification process more interpretable and more transparent.

Take the guide's insurance support ticket task, built in Python with `claude-haiku-5-5`. Two of its categories are Billing Inquiries and Billing Disputes, and a written justification would let a reviewer read the stated reason for placing a ticket in one instead of the other. Explainable results are one of the guide's stated design goals.